**Q: How much cheaper per token is Claude Sonnet 5.6 than Claude Opus 5.6?**

Exactly half, on both input and output, at the prices announced for their launch on December 21, 2026. Prices are quoted per MTok, meaning per million tokens.

| Model | Input per MTok | Output per MTok |
|---|---|---|
| Claude Sonnet 5.6 (`claude-sonnet-5-6`) | $2 USD | $10 USD |
| Claude Opus 5.6 (`claude-opus-5-6`) | $4 USD | $20 USD |

As a worked example, a job that uses 3 MTok of input and 1 MTok of output would come to $16 on Sonnet 5.6 ($6 + $10) and $32 on Opus 5.6 ($12 + $20). That comparison assumes both models consume the same number of tokens.